Searching CloudTrail Data events turned up nothing when an engineer at an event-ticketing company tried to learn who had retired the store of logins that its agents use. The call was logged, but under the other event type. On Claude Platform on AWS, that store is a Claude Managed Agents vault, and every vault route, credential routes included, is a CloudTrail Management event. Each vault operation has its own IAM action:

```text
POST   /v1/vaults               CreateVault
GET    /v1/vaults               ListVaults
GET    /v1/vaults/{id}          GetVault
POST   /v1/vaults/{id}          UpdateVault
POST   /v1/vaults/{id}/archive  ArchiveVault
DELETE /v1/vaults/{id}          DeleteVault
```

The engineer switches the search to Management events. To narrow who can retire a vault in the future, he grants `aws-external-anthropic:ArchiveVault` and `aws-external-anthropic:DeleteVault` only to the roles that need them, since they are distinct from `UpdateVault`.